**The `Authorization` header on Create Plugin Version**

`Authorization: Bearer $ANTHROPIC_API_KEY` is the header that authenticates a cURL request to Create Plugin Version, the Claude API endpoint that uploads a new version of an organization-owned Plugin.

```bash
-H "Authorization: Bearer $ANTHROPIC_API_KEY"
```

The credential in that variable must be an Admin API key that carries the `write:plugins` scope. Access also depends on the kind of organization: the Plugins API is available to Claude Enterprise organizations only. It is not available to Claude Platform (Claude Console) organizations, nor to organizations that have HIPAA readiness enabled.